The Claude marketplace listing for Ask Analytics, the connector to Rystad Energy's analytics library, gives three typical questions: "What has Rystad published on floating offshore wind costs this year?", "Summarize Rystad's view on Brent price drivers for 2027 with sources", and "Which recent reports cover LNG supply in Asia?"